A skill that doesn't need the safety net is the aim for Claude for Legal contributors; a plugin that has no net is not. Even after a skill's `SKILL.md` has been improved to carry the right behavior on its own, the plugin-wide protection remains in place. `CONTRIBUTING.md` in anthropics/claude-for-legal makes this a workflow rule: "Do not remove the shared guardrails from CLAUDE.md."